**Which version and beta values to send when archiving a Claude API environment**

To match Anthropic's examples for archiving an environment, include two dated headers, and note that the dates differ. The API version is `2026-10-21`, while the beta name ends in `2026-04-01`:

```
anthropic-version: 2026-10-21
anthropic-beta: managed-agents-2026-04-01
```

All three platform examples for the beta Archive Environment endpoint (`POST /v1/environments/{environment_id}/archive`) use these values unchanged, whether the host is Anthropic's API, Claude Platform on AWS or Google Cloud (Anthropic managed).